Gareth pushed a rule requiring Anthropic sign-in through his organization's server-managed settings, and test machines carried on as if nothing had changed.

The placement is the problem. Claude Code's `enforceAnthropicSignIn` key (v2.1.329 or later), which requires a claude.ai login on Anthropic's API or an Enterprise Admin Console sign-in, is managed-only, and Claude Code ignores it in server-managed settings, in the HKCU registry, and in policy helper output.

Gareth should put it in a managed settings file, where it applies even beneath server-managed settings. If a machine also has an MDM policy, the key goes in that policy. A `managed-settings.json` example:

```json
{
  "forceLoginOrgUUID": "xxxxxxxx-xxxx-xxxx-xxxx-xxxxxxxxxxxx",
  "enforceAnthropicSignIn": true
}
```

Once it takes effect, the key also stops Claude Desktop sessions running on a cloud provider or gateway, which Gareth should account for first.